A game studio's asset browser lets Claude fetch artwork from a remote tool. Character portraits in PNG come through, while looping sprites, tiny icons and TIFF scans often turn into a line of text.

The browser relies on the MCP connector (beta) in the Messages API, which calls remote Model Context Protocol (MCP) servers and passes tool images along under `mcp-client-2026-11-21`. Even with that header, the API can omit an image because of the file itself. Animated images and very small images may be left out, and so may any format besides JPEG, PNG, GIF or WebP. Omission can also happen when the images are too large or too numerous.

If the studio controls the server, it can avoid these triggers by returning fewer, still images of moderate size in one of the four formats. Client code should still check each block's `type`.